Console output in the Claude API C# quickstart comes from one line, `Console.WriteLine(textBlock.Text)`, which runs for every text block in the reply stored in `message`:

```csharp
foreach (var block in message.Content)
{
    if (block.TryPickText(out var textBlock))
    {
        Console.WriteLine(textBlock.Text);
    }
}
```

This loop closes a file that starts with `using Anthropic;` and `using Anthropic.Models.Messages;`, both from the Anthropic C# SDK. That file is `Program.cs`, whose contents are overwritten in a console project generated by `dotnet new console -n ClaudeQuickstart`.